During a bad evening release, a site reliability engineer named Oksana watched three colleagues argue over whether things were broken enough to undo it. She wants the conditions written in advance and needs to know which ones to write.

The Rollback Triggers section that the `/deploy-checklist` skill generates, as part of Anthropic's Engineering plugin, names three conditions, each with a placeholder:

```markdown
### Rollback Triggers
- Error rate exceeds [X]%
- P50 latency exceeds [X]ms
- [Critical user flow] fails
```

The first is an error rate above a set percentage. The second is P50 latency, the median response time, above a set number of milliseconds. The third is the failure of a named critical user flow. The template supplies no default numbers, so Oksana's team fills in the two thresholds and names the flow, such as login, before the deploy begins.